A farm cooperative's developer maintains a flag in every service that strips outside integrations from its crop-advice agents on demand. Keeping those flags in sync is tedious, and he wants a single switch.

For Claude Managed Agents (beta), an organization admin can turn off the MCP connector, the feature that links agents to Model Context Protocol servers, in the Claude Console. While it is off, three operations fail:

- creating a session whose agent has MCP servers;
- updating a session to add an MCP server;
- validating an MCP OAuth credential in a vault (a collection of registered credentials).

This differs from his flags for new work: session creation is refused outright for such agents. Sessions that already exist continue without their MCP tools. The Console setting is not available on Amazon Bedrock, so it cannot replace his flags for agents run there.